On her work laptop, a site reliability engineer moves the slider opened by `/effort` with letter keys she chose herself. She copied `~/.claude/keybindings.json` to a second machine that runs Claude Code v2.1.270 and wonders whether these keys are covered there:

```json
{
  "bindings": [
    {
      "context": "EffortSlider",
      "bindings": {
        "h": "effortSlider:decreaseEffort",
        "l": "effortSlider:increaseEffort"
      }
    }
  ]
}
```

That version is too old, because both actions require Claude Code v2.1.284 or later. They belong to the `EffortSlider` context, the slider that opens when `/effort` runs with no arguments. `effortSlider:decreaseEffort` (default Left) moves the slider to the next lower effort level, and `effortSlider:increaseEffort` (default Right) moves it to the next higher one.

A third action has the same version requirement: `effortSlider:toggleUltracode` (default Tab) turns ultracode on or off for this session, when the slider offers it.